**Q: My understanding is that analytics-ask, in Atlan's Analytics Agent plugin, is only for asking questions once things exist, and won't do the setup. Do I have that right?**

Yes. Atlan's description of the `analytics-ask` skill says it is not for setup. It answers data questions, drawing on metrics and saved queries in Atlan Trident or on a setup kept on your local machine. The kinds of request it is meant for are totals, rates, trends, breakdowns and follow-ups. A question about a total, followed by a request to break that total down, fits it well. Setting up metrics on your data belongs to a different skill in the same Claude marketplace plugin, `analytics-build`.